**Old `httpx.Response` objects reaching the Claude Python SDK 1.x**

Converting only the outermost object given to `Anthropic(...)` is not enough when upgrading Anthropic's Python SDK from 0.x to 1.x. Picture a tracing wrapper whose inner transport is still `httpx.HTTPTransport()`: the responses it passes along are old `httpx.Response` instances, while `anthropic` 1.x works with types from `httpx2`, the maintained fork of `httpx`. All of a project's own HTTP middleware therefore moves to `httpx2`. That means the delegate transport, the wrapper's `BaseTransport` base class, any `Auth` flow, and the type annotations on `event_hooks` callables.